**Handling unreadable, encrypted thinking in a response**

Sometimes a Claude Messages API response includes a content block whose payload cannot be read. This happens when part of the model's thinking has been redacted for safety: the contents come back encrypted and opaque. The block still has to be kept, because a multi-turn conversation that continues must send it to the API again with no modifications. The encrypted payload is stored in a string field named `data`, and the block is recognized by its `type`, which is `"redacted_thinking"`.